A developer of a PHP quoting tool for landscapers wrote a wrapper that clears the server's key variable before building a token-based Claude API client. Without it, the machine's key rode along on every request next to the token.

Version 1 of the Anthropic PHP SDK, which targets API version `2026-10-21`, makes that wrapper unnecessary. When `Anthropic\Client` receives exactly one of `apiKey`, `authToken`, or `credentials`, it uses that one and reads no credential from environment variables or from a profile on disk.

```php
$client = new Client(authToken: $token);
```

With `ANTHROPIC_API_KEY` still set on the server, this client sends the token alone. Earlier versions of the SDK sent the environment's key together with it, which is the behavior the wrapper was hiding. `$token` must not be `null`, because a `null` argument counts as not passed and the client then searches the environment.